A travel-booking startup keeps its Claude Managed Agents definitions in one folder, and a developer wants to know what would be touched if she synced the whole folder at once instead of listing files.

The `ant apply` command of the Anthropic CLI (`ant` 2.18.0 or later) syncs resource files to the Claude API. Given `.` or a directory, it walks to any depth and applies everything that looks like a resource:

- any file with a top-level `type:`
- any file directly in `agents/`, `environments/`, `memory_stores/`, `vaults/` or `deployments/`
- any file whose name is or starts with `agent`, `environment`, `memory_store` or `deployment`
- any directory holding a `SKILL.md`

A file needs to match only one rule, however deep it sits. She can preview the result with every field shown and nothing changed:

```sh
ant apply --dry-run -v .
```